`disconnected` and `not_connected` are easy to confuse in the Claude user profiles API, where both are values of `connection_status.type` for Claude Platform OAuth linked billing (beta). The first marks a user profile that was linked and whose connections have ended, and the Claude Console shows it as **Unlinked**. The second marks a profile that has never been linked to the app, and the Console shows it as **Not linked**. A connection is the record that ties a customer's Claude organization to the profile.